Two teams share an organization on Claude Platform, and their platform lead, Fatuma, wants to know whether a colleague or an automated process switched on a workload identity federation rule for a particular workspace.

The Claude API records this in the `FederationRuleWorkspace` object, which the Add Federation Rule Workspace endpoint (`POST /v1/organizations/federation_rules/{federation_rule_id}/workspaces`) returns. Its `created_by_actor_id` field holds the tagged ID of the actor that enabled the workspace for the rule. A tagged ID starts with a prefix, and here it takes the form `user_...` or `svac_...`. The field is typed as string or null and is filled only if the actor is known, so Fatuma's reporting code has to handle null. The neighboring `created_at` field tells her when the enablement happened.